Lena's newsroom assistant starts out working only from local files. When an editor asks for current coverage, she wants Claude to start searching the web, and she has no search code of her own to run.

A server tool, which the API runs itself, fits this case. With the Anthropic TypeScript SDK's tool runner, `BetaToolRunner`, created with `betas: ['inline-tools-2026-09-15']`, she passes the raw definition to `addTools()`:

```ts
runner.addTools({ type: 'web_search_20250305', name: 'web_search' });
```

A raw definition is sent as given, and the tool runner never runs it. The runner also stops running any tool of the same name, so a runnable tool that Lena had named `web_search` would no longer be executed.

Raw definitions behave differently for client tools, the ones that the application has to execute. A call to a raw client tool gets the same "not found" error result as when that definition is passed in `tools`.